The dispatcher is the component of self-hosted Claude Managed Agents on Kubernetes that manages an environment's sandboxes. It runs as the `cma-dispatcher` Deployment, and commands reach it through the environment's namespace, as in `kubectl -n cma logs deployment/cma-dispatcher --since=6m`, where `cma` is replaced by the namespace in question. Its log matters before an upgrade from 0.16.0 or earlier, because it names deleted or lost sessions whose `/workspace` volumes that upgrade can permanently delete.